`token_lifetime_seconds` applies to the Anthropic access token, the credential that an Idira Secure Workload Access (SWA) workload gets back after exchanging its JWT-SVID (short-lived identity JWT) through Workload Identity Federation. It is set on the federation rule and limits how long those access tokens last, for example:

```json
"token_lifetime_seconds": 600
```

Setting it is one of the ways to scope a rule, and it isn't the only thing that limits a token's lifetime.